# Worked example: an advisor call left pending

A coding agent uses the Messages API's advisor tool (beta header `advisor-tool-2026-03-01`), so its executor model can ask an advisor model for a plan. One response ends with `stop_reason: "pause_turn"` and this content:

```json
[
  {
    "type": "server_tool_use",
    "id": "srvtoolu_abc123",
    "name": "advisor",
    "input": {}
  }
]
```

No `advisor_tool_result` refers to `srvtoolu_abc123`, which means the advisor call is pending. The agent, written with the Python SDK, adds the assistant message untouched and sends again:

```python
messages.append({"role": "assistant", "content": response.content})
response = client.beta.messages.create(
    model="claude-sonnet-5",
    max_tokens=16000,
    betas=["advisor-tool-2026-03-01"],
    tools=tools,
    messages=messages,
)
```

Here `tools` contains the same advisor definition as before. Neither a new user message nor a `tool_result` block is needed. The API performs the waiting consultation, and the executor's turn proceeds in the new response. Should that response pause as well, the agent repeats the step. Had the agent removed the advisor from `tools`, the API would have answered with a 400 `invalid_request_error`, since nothing would define the tool that the pending block invokes.

Later, the executor calls both the advisor and one of the agent's own client tools in a single turn. This time the stop reason is `"tool_use"`, and the advisor call is again unanswered. The agent runs its tool and returns `tool_result` blocks in the ordinary way, keeping the advisor in `tools`. The API executes the pending advisor call as that next request begins.